**Narrowing down why a client cannot reach its MCP server**

Start with what the client recorded in its logs, then confirm that the server process is alive. Next, take the client out of the picture by testing the server by itself in the MCP Inspector. After that come the protocol checks: whether the protocol versions are compatible, and whether the `_meta` fields on each request and the `server/discover` response show that client and server declared what was expected. This sequence is the Model Context Protocol (MCP) troubleshooting procedure for servers that fail to connect.